An event planner keeps vendor quotes in folders on his laptop, discusses logistics in Slack, stores contracts in Google Drive and checks venue details on websites. He wants an AI that can work in all of those places without him gathering everything into one window first.

Claude Cowork is Anthropic's product surface for agentic knowledge work, where the user describes an outcome and Claude plans the steps, executes them and delivers the result. It fills the role for knowledge work that Claude Code, the agentic harness, fills for developers.

Cowork runs on the desktop and reaches work where it already lives. It works with local files and folders, with connected cloud apps such as Slack and Google Drive, and with the browser via Claude in Chrome. Those three routes cover the planner's quotes, his messages and contracts, and the venue sites.